Nadia, an operations engineer at a utility, tried to measure how many requests went to her gateway's custom model names by counting warning lines in Claude Code's stderr. A long `-p` run that clearly made many requests gave her a count of two.

The line she counted, `[claude-code:unrecognized_model]`, can't serve as a request counter. Claude Code writes it once per model ID per process, when it sends a request for an ID that its version doesn't recognize and that no `modelOverrides` entry maps to a recognized model. More requests with the same ID in that process add nothing.

Each further unrecognized ID gets a separate line, such as an ID that a subagent or background functionality uses. Nadia's two lines therefore mean two distinct IDs. The JSON on each line tells them apart: `model` gives the configured string, and a `query_source` starting with `agent:` points to a subagent.